`thinking_delta` and `text_delta` are two values of `event.delta.type` on `content_block_delta` events in a Claude API stream read with the TypeScript SDK. Each keeps its content in a differently named field: a `thinking_delta` uses `event.delta.thinking`, while a `text_delta` uses `event.delta.text`. A `switch` on the delta type selects the right field.

```typescript
// stream comes from client.messages.stream({ ... })
for await (const event of stream) {
  if (event.type === "content_block_delta") {
    switch (event.delta.type) {
      case "thinking_delta":
        process.stdout.write(event.delta.thinking);
        break;
      case "text_delta":
        process.stdout.write(event.delta.text);
        break;
    }
  }
}
```